An engineer maintaining a library catalog assistant tested its Claude API client against `https://code.claude.com/docs` and saw a `wrong curve` handshake error. Two tickets are on the board: one adds a single curve to the encryption settings, and the other enables a newer protocol version. Only one fits in this sprint.

Either fix addresses the test failure, which relates to the certificates for `api.anthropic.com`, `platform.claude.com`, and `claude.ai` moving to P-384 keys. Enabling the curve (`secp384r1`) is valid, but enabling TLS 1.3 is the recommended choice.

Future requirements favor the second ticket as well: the Claude API is going to require TLS 1.3. A client that only gains the curve will still need TLS 1.3 later. When enabling it, keep the current TLS versions and curves turned on, since disabling them can break connections.